Reclaim.ai in Claude drafts calendar changes for review, according to its Claude marketplace listing. The listing says that all calendar changes are drafted for the user to review holistically, meaning as a whole. It also describes an option for the user to see the optimized schedule visually before applying it.